Beyond childhood immunization data, the PopHIVE Public Health Data plugin in the Claude marketplace includes several other kinds of data. Its listing names respiratory disease surveillance from multiple CDC systems, wastewater monitoring, Google Health Trends and chronic disease prevalence data. The respiratory surveillance comes from more than one CDC system, not a single one.